**Q: I'm preparing to present an MCP SEP and want to spend my time on the right things. What do Core Maintainers weigh?**

A: Formal review of a Model Context Protocol Specification Enhancement Proposal (SEP) considers four areas:

1. the working prototype, which is required before acceptance;
2. the benefit to the MCP ecosystem;
3. community support and consensus;
4. fit with the roadmap and the design principles.

Working code is only one part of that list, so be ready to explain who benefits and what support the proposal has. Building consensus and recording dissenting opinions are your responsibility as author. On roadmap fit, SEPs outside the roadmap's priority areas face a longer queue and a higher bar.